**Q: Do I have to learn the exact source type names before I can filter Defense.com threats through Claude?**

Not according to the plugin's Claude marketplace listing. It says that Defense.com Threat Analysis, the plugin connecting Claude to a Defense.com portal, supports 200+ source type aliases. An alias is an alternative name for a source type, and the aliases exist to allow natural language queries. The listing gives two sample queries:

```
show me pentest findings
get m365 threats
```

Source type is one of the ways the plugin filters threats and security issues, alongside risk level, assignee and keyword, and its tool list includes `get_threats_by_source`. The 200+ figure is the listing's own claim.